A contractor's building-code assistant logs two consecutive calls with very different numbers. The first shows a huge write and no reads, and the second a small write and a huge read. The developer wants to confirm that this is the intended shape.

It is, for prompt caching in the Claude Messages API with four `cache_control` breakpoints (markers ending cached segments) on tools, instructions, RAG documents (the retrieved code excerpts) and the final user message.

On the first request, `cache_creation_input_tokens` counts all four segments, and `cache_read_input_tokens` is 0 because nothing was cached yet.

On a later request within the cache lifetime that only adds a user message, with the fourth breakpoint moved onto it, `cache_creation_input_tokens` counts just that message and the previous assistant turn. `cache_read_input_tokens` counts everything cached before: tools, instructions, documents and previous conversation. `input_tokens` stays near 0 both times.